A field service team that wants Claude to answer questions about its own operation, drawing on its own service tickets, equipment records, standard operating procedures (SOPs) and service manuals, needs Claude to be able to read those records. For companies that keep them in a Motherboard workspace, the Motherboard connector in Claude's marketplace provides that access, and it provides it for reading only.